**Can the spreadsheet inside Claude make charts, or is it only cells and formulas?**

It makes charts. Claude Sheets, the spreadsheet built into Claude and currently in beta, offers bar, line, and pie charts, plus a wide range of other chart types that Claude can generate. To add one yourself, select cells with numbers, select "Insert chart" in the toolbar or right-click and select "Make chart," then pick a chart type. If you can edit the sheet, you can also select your data, select "Insert chart," describe the chart you want in words, and select "Make this chart." When Claude does that work, it counts toward your plan's usage limits.